Enabling `workflows` in an agent's `multiagent_20261001` block grants a capability: the Claude Managed Agents (beta) agent can now start dynamic workflow runs, in which several agents work through the pieces of a job. The agent should also be prompted to use that capability, so its `system` prompt always gets a line saying when a run is called for. The line is selective and limits runs to tasks that need them. It is never phrased as "always use a workflow run", because each agent in a run uses tokens.